**Starting Claude in a particular folder of a repository**

A team using Claude Code's self-hosted runner may want Claude to begin in one specific folder of the repository while its settings and hooks keep loading the usual way. Version 2.1.330 (November 20, 2026) gave the runner two equivalent ways to request that. One is the environment variable `SELF_HOSTED_RUNNER_START_DIR`, and the other is the command-line flag `--start-dir`. Neither alters how hooks or settings are loaded.